**Q: What's the top-level response shape when listing organization webhooks on the Claude API?**

The beta endpoint `GET /v1/organizations/webhooks` (header `anthropic-beta: webhooks-2026-10-07`) returns an object with four fields:

- `data` is an array of `BetaOrganizationWebhookEndpoint` objects, the organization webhook endpoints on this page.
- `has_more` is a boolean that says whether more endpoints follow the page in list order.
- `first_id` is the first ID in `data`.
- `last_id` is the last ID in `data`, and it can be sent as `after_id` to get the next page.

Both `first_id` and `last_id` are typed as optional string or null, so your parser should handle them being absent or `null`.